Voice commands in a smart-kitchen timer app go to Claude Sonnet 5.6, and the developer wants the model to answer without reasoning first. He tried the off setting and got a 400. Lowering the effort and resending produced the same error, and so did a small token allowance for reasoning.

Thinking is always on for Claude Sonnet 5.6, Claude Opus 5.6 and Claude Opus 5.5. On all three, `"thinking": {"type": "disabled"}` returns a 400 at every effort level, and a thinking budget returns a 400 as well.

Two request shapes are valid, and they are equivalent: leave `thinking` out of the Messages API body, or send `"thinking": {"type": "adaptive"}`. What the developer can control is depth, through `output_config.effort`, whose default on these models is `medium`:

```json
"output_config": {"effort": "medium"}
```